**How do I verify that new Bundle instructions took effect? I'd just ask Claude in the conversation I already have open.**

That test would mislead you. After you change a Claude Tag Bundle's instructions, the new text goes only to sessions that start after the update. A session already in progress doesn't receive it, so check in a session that begins later. The same timing holds in every Slack channel and workspace where the Bundle (a named set of access with optional instructions for Claude) is attached, since all of them share one text. To confirm what is stored, read `instructions` on the Bundle that the update call returns. The Claude Tag API is in beta and is available to Claude Enterprise organizations only.